**Decision guide: is this research plan healthy?**

This guide follows the Risk Assessment and Assumption Analysis reference (Skill 2) of the scientific-problem-selection skill in Anthropic's bio-research plugin. It assumes each project assumption has a risk score from 1 (very likely) to 5 (very unlikely) and a time to test.

**First, check the numbers and timing.** The skill treats any of these as a warning sign:
- An assumption at risk level 5 is more than 2 years out.
- More than 3 assumptions score 4-5.
- The highest-risk assumptions come at the end of the timeline.

**Second, check the reasoning behind the plan.** These are warning signs too:
- High-risk assumptions are rationalized as things that will "probably work out."
- The plan is to "start with the easy stuff" while risk tests are avoided.
- Clear go/no-go criteria, the results that mean proceed, pivot or stop, cannot be stated.

**Third, look for positive indicators.** A project in good shape runs its riskiest tests within the first 6 months, has multiple paths to success, knows what it will do if key assumptions fail, distributes risk over the timeline, and tests assumptions instead of confirming hopes.

**Finally, schedule the verdicts.** The skill's two-page Risk Assessment Document closes its second page, the Risk Mitigation Plan, with Decision Points written in this template:

- **Month X:** Evaluate [assumptions A, B] → Go/Pivot/Stop decision
- **Month Y:** Evaluate [assumptions C, D] → Go/Pivot/Stop decision

Each line names a month, the assumptions examined then, and the choice among continuing, changing course and ending the work.